**New here. To test our Claude Enterprise MCP tunnel, is there a command I run against it from my terminal to generate the traffic?**

The test traffic comes from claude.ai, through a member of your organization, once the MCP server has a connector. The member does three things:

1. Finds the connector in their connector settings in claude.ai.
2. Clicks **Connect** to sign in.
3. Asks Claude to use one of the connector's tools.

Your terminal comes in afterward. Within 2 minutes of the call, search the `mcp-proxy` log for `request completed` and find the line with the connector's hostname in `request_host`. A `status` of `200` or `202` at the time of the request means the tunnel works. Research preview tunnels need release 3.0.0 or later for this test.